The `metadata` parameter of Update Deployment (`POST /v1/deployments/{deployment_id}`, beta Claude API) is applied to a Claude Managed Agents deployment as a patch rather than a full replacement. A key set to a string is upserted, meaning inserted or updated, and a key set to null is deleted:

```json
{"metadata": {"team": "orders", "old_label": null}}
```

Omitting the field preserves the metadata. The stored set is limited to 16 keys of up to 64 characters each, with values of up to 512 characters.